**When I prospect among accounts already in Common Room, does Claude search the whole workspace by default?**

The default is narrower than that. The prospect skill in the Common Room plugin has Claude begin by fetching the `Me` object to get the user's segments. When prospecting against `Organization` records, which are accounts already in Common Room, Claude is told to filter within "My Segments" unless the user asks for a broader search. To go beyond your own segments, say so in the request.

For the filters themselves, the skill directs Claude to check `commonroom_get_catalog`, which shows the filters each object type has. That matters because `Organization` and `ProspectorCompany`, the type for companies not yet in Common Room, have different filters.